**We'd like every Claude Enterprise spend cap kept in version control and synced by a job: org default, groups, seat tiers, individuals. How much of that can the API manage?**

Only the individuals. The Spend Limits API writes and deletes per-user spend limits and nothing above them. `POST /v1/organizations/spend_limits` accepts only `scope.type: "user"`, and `DELETE /v1/organizations/spend_limits/{spend_limit_id}` cannot remove seat-tier, group, or organization-level rows. Those defaults are configured in claude.ai settings.

Your job can therefore own the per-user overrides, using an Enterprise Admin API key with the `write:spend_limits` scope. With `read:spend_limits` it can also call `GET /v1/organizations/spend_limits/effective`, where each member's row has a `source` showing where that member's limit is inherited from.